Inserts keep failing in a theater company's database of cloud Claude conversations, because its "sender" column refuses empty values and many messages have nothing to put in it.

The column is fed from `sent_by_user_id`, a field on each message that the Compliance API remote session messages endpoint returns to Claude Enterprise organizations. The field has a narrow job. On agent-owned sessions, it records the user who sent a given user message, and only when a sender is attributable. In every other case it is `null`, and that includes all messages whose `role` is `assistant`.

Empty values are expected, so the column should accept them. When `sent_by_user_id` holds a value, store it as the sender of that `user` message. When it is `null`, leave the sender unknown and rely on `role` to tell user messages from assistant messages.